**Q: For Google Cloud (Anthropic managed), I assumed the workspace goes in a header when creating an agent. Is that right, and what do I authenticate with?**

On Google Cloud (Anthropic managed), both the project and the workspace ID go in the URL path. Authentication is a bearer token printed by `gcloud`. Create Agent belongs to the Managed Agents beta, so the `managed-agents-2026-04-01` beta header is required.

```bash
curl https://claude.googleapis.com/v1/projects/$ANTHROPIC_GOOGLE_CLOUD_PROJECT/locations/global/workspaces/$ANTHROPIC_GOOGLE_CLOUD_WORKSPACE_ID/invoke/v1/agents \
    -H 'Content-Type: application/json' \
    -H 'anthropic-version: 2026-10-21' \
    -H 'anthropic-beta: managed-agents-2026-04-01' \
    -H "Authorization: Bearer $(gcloud auth application-default print-access-token)" \
    -d '{"model": "claude-opus-5-5", "name": "My First Agent", "tools": [{"type": "agent_toolset_20260401"}]}'
```

The location segment is `global`, and the path ends in `/invoke/v1/agents`.